Porting a Claude Managed Agents call to TypeScript from a cURL command, or from code written against another language's SDK, invites a shortcut: copying the names over and assuming they match. That extrapolation should be avoided for classes, methods, namespaces and fields alike. Before writing an unfamiliar call with `@anthropic-ai/sdk`, check the actual binding in the relevant docs page or in the TypeScript SDK repository.